A university lecturer named Tomás is preparing a lab session in which students connect an AI agent to cloud services on Azure. His worry is setup time. If every Azure tool needed its own separate server, half the class would be spent installing things.

The Azure MCP Server, listed as a plugin on the Claude marketplace, addresses that concern directly. According to the listing, it offers "All Azure MCP tools in a single server," so his students would set up one server for the whole set of tools. The listing also says that the server implements the MCP specification, meaning the Model Context Protocol defined at modelcontextprotocol.io, "to create a seamless connection between AI agents and Azure services." Tomás can send his class to claude.com/marketplace/plugins/azure-mcp-server, where an "Add to Claude" link appears, and to modelcontextprotocol.io for the specification that the server follows.